**Q: I've been reading up on the file checks beta for Inference hooks in Claude Enterprise. My understanding is that our endpoint can only go by a file's details and never gets to judge what's inside it. Is that right?**

No, content counts too. According to Anthropic's December 4, 2026 announcement, your organization's endpoint can base its decision on any of three things: the file's details, its Microsoft sensitivity label, or its content. Using those, the endpoint allows or denies the uploaded file before Claude stores it. This applies to files uploaded in chats and classic projects in claude.ai, and file checks are off by default.